**Porting resource-listing code to another language**

Moving code that lists a session's mounted repositories between SDKs means rewriting the call chain. In Claude Managed Agents (beta), Python, TypeScript and Ruby share lowercase names, as in `client.beta.sessions.resources.list()`. Go and C# capitalize each segment: `client.Beta.Sessions.Resources.List()`. Rust and Java add parentheses at each step, giving `client.beta().sessions().resources().list()`. PHP chains with arrows and writes `$client->beta->sessions->resources->list()`.